# Decision guide: legacy Usage and Cost API or Usage and Cost Analytics API

The legacy Usage and Cost API consists of `/v1/organizations/usage_report/messages` and `/v1/organizations/cost_report`. The Usage and Cost Analytics API, in beta, serves `/v1/organizations/analytics/usage` and `/v1/organizations/analytics/cost`. Four questions separate them.

**Is the organization on Claude Enterprise?** The two legacy endpoints aren't available to it. An integration that called them with an Analytics API key moves to the Analytics endpoints, where `workspace_id` and `api_key_id` come back `null`. Usage totals can rise, because activity such as Cowork, text chats in Claude, and Claude Code in the terminal is counted there and was left out of the legacy usage report.

**How soon must usage show up?** Legacy usage data typically appears in about 30 minutes, with cost data daily. Analytics data typically refreshes within 4 hours, may need up to 24, and can change later with no date on which a month becomes final.

**How far back does the report reach?** The legacy API takes any range. Analytics requires `starting_at` to fall on or after January 1, 2026, and within the past 456 days. One request spans 31 days at most, or 24 hours with `1m` buckets, and `ending_at` is mandatory once `time_bucket_width` is set. Longer periods mean several requests.

**Which measurements are needed?** Only Analytics offers these:
- `requests` counts on both endpoints and `total_tokens` on usage rows
- code execution in the usage data, as rows with `model: null`
- `list_amount`, the cost at list prices, beside a six-decimal `amount` such as `"123.450000"`
- the actual `service_tier` on cost rows, where legacy shows only `standard` or `batch`